**Q: I wrote retry logic for truncated JSON from the Claude API, but my replies never get truncated in development. How do I trigger it on purpose?**

Set `max_tokens` to 20 in your first request. That parameter limits how much Claude can think and write, so the reply should get cut off. The response's `stop_reason`, which says why Claude stopped, should be `max_tokens`, and your app should then try again with a higher limit.

In Python, where `ask_claude` is your own function that calls `client.messages.create` with `model="claude-opus-5"` and a structured outputs JSON schema in `output_config`:

```python
response = ask_claude(message, max_tokens=20)  # test value
if response.stop_reason == "max_tokens":
    response = ask_claude(message, max_tokens=16000)
```

Watch for the retry itself, because the API returns no error for a cut-off reply. When the test is done, change `max_tokens` back to its original value.